**From unlinked customers back to working connections**

Fresh connection IDs and OAuth tokens, stored over the old ones, mark the end of recovery from an archived billing account in Linked billing (Claude Platform OAuth beta). Customers supply them by linking again under their existing user profiles, after being unlinked in the Claude Console. Before that, the back end must authenticate as a newly created service account that has its own federation rule and belongs to the app's default workspace, and a few minutes must pass. The account is assigned on the **Client authentication** tab: **Change** under **Operator service account**, select it, then **Change service account**.